**Q: We run long Agent SDK jobs and some `claude -p` pipelines, and I'd like to control the point where they compact instead of taking whatever the default is. How?**

Set the auto-compact window in your Claude Code settings. The auto-compact window determines when a session compacts, and setting it yourself is how you opt out of the default.

That default is called `auto`. It applies to Agent SDK sessions and to non-interactive Claude Code runs started with `claude -p` whenever no window has been set. Its size is chosen by Anthropic and tuned for each model, so it is not one universal value. Leave the setting alone if the per-model size suits your jobs; configure the window in settings when you want a different compaction point.